**What `null` does and doesn't tell you about a member's instructions**

A member who is absent from the list, or who shows `null` for both instruction values under `include_unset=true`, may still have instructions saved for Claude. A person who never set any looks exactly like a person whose values are being hidden, and saving fresh instructions does not bring a hidden member's text back. In the Claude Compliance API `user_preferences` endpoint, in beta for Claude Enterprise organizations only, the hidden case is known as withheld instructions.